A new hire at a sporting goods retailer asks Ben, the HR coordinator, how to get started with Claude. The only material he can find is a launch-day slide deck that predates several features. Sustaining Claude Enterprise adoption takes recurring habits, and Anthropic names several.

To surface what is working and what needs attention, the organization runs periodic user surveys, usage analytics reviews and roundtables of champions, the enthusiastic early adopters who help drive adoption in their teams. Training materials are refreshed quarterly to reflect new features and lessons learned. Claude onboarding is also incorporated into standard new hire orientation. Ben can add Claude to the orientation agenda that he already runs, schedule a quarterly update of the deck, and use survey and roundtable findings to decide what the update should cover.